After adding a second workspace with `ant auth login --profile other-ws`, a user of the Claude Platform `ant` CLI will find that `ant auth status` lists `other-ws` as the active profile. This is expected: the sign-in activates the profile it names, and commands that name no profile then use it. If the day-to-day profile is `default`, the way back is `ant profile activate default`.